**Callbacks first, meeting controls second**

Before users get interactive controls for a Zoom meeting in an Unreal project, the event callbacks of the wrapper (the Unreal-facing layer of the Meeting SDK) should already be bound. Binding them is the last of four steps, following context initialization, authentication with a backend-provided short-lived token or signature, and the join/start trigger. The rule comes from the Zoom plugin for Claude, a partner-built plugin in the GitHub repository anthropics/knowledge-work-plugins, whose Meeting SDK skill states it in the Unreal join/start pattern.